An agritech startup analyses drone photos of fields with an agent running on its own hardware. The on-call engineer keeps a whiteboard tally of waiting jobs and restarts a machine whenever one job has to be called off.

Claude Managed Agents (beta) offers two endpoints for self-hosted environments that replace both habits. WorkQueueStats reports the work queue's depth, pending work and workers. StopWork stops a work item that has been claimed. Both authenticate with `x-api-key`.

```bash
curl https://HOST/v1/environments/$ENV_ID/work/stats \
  -H "x-api-key: $API_KEY" \
  -H "anthropic-version: 2026-10-21" \
  -H "anthropic-beta: managed-agents-2026-04-01"
```

Here `HOST` stands for the Claude API host. Calling off one job is `POST /v1/environments/{environment_id}/work/{work_id}/stop` with the same headers. The Python and TypeScript SDKs expose the pair as `client.beta.environments.work.stats` and `client.beta.environments.work.stop`.